**Forum thread: adding fast mode and web search to a usage exporter**

*Question.* I maintain a small exporter that polls `/v1/organizations/usage_report/messages` for our Claude Console organization. We have started using fast mode and web search. Can the exporter show both, or does this endpoint only count tokens?

*Answer.* It can show both. Note first that you are on the legacy Usage and Cost API. It is supported for Console organizations, though anything newly built should go to the Usage and Cost Analytics API, currently in beta.

Fast mode appears through the `speed` dimension. Grouping by speed and by model separates each model's standard usage from its fast usage. In cURL, with an Admin API key:

```bash
curl "https://api.anthropic.com/v1/organizations/usage_report/messages?\
starting_at=2026-02-01T00:00:00Z&\
ending_at=2026-02-08T00:00:00Z&\
group_by[]=speed&\
group_by[]=model&\
bucket_width=1d" \
  -H "anthropic-version: 2026-10-21" \
  -H "x-api-key: $ANTHROPIC_ADMIN_KEY"
```

For a chart of fast mode alone, replace the `group_by[]=speed` line with `speeds[]=fast`. That filter has two valid values, `standard` and `fast`.

Web search is a server-side tool, and the endpoint tracks server tool usage alongside its token figures for uncached input, cached input, cache creation, and output. The same endpoint therefore serves both additions.

*Follow-up.* My HTTP library sends its own default User-Agent. Should I change it?

*Answer.* Yes, Anthropic recommends that integrations set this header, since it helps Anthropic understand usage patterns. Put your exporter's name, version, and URL into this shape:

```text
User-Agent: YourApp/1.0.0 (https://yourapp.com)
```